The thinking-block check in the Messages API confirms that the system prompt, tools, and messages ahead of a returned thinking block are unchanged. On Claude Sonnet 5.6, failing it yields the "bound to a different conversation" 400 error by default. Deliberate edits aren't the only trigger. Omitting an empty thinking block from the history can fail the check, and a change in an MCP server's tool list can too. Any migration fix that alters the tools should therefore be applied in new conversations.